Daily takings at a bakery rise and fall in ways the owner cannot explain, and he would like to separate the regular rhythms from the one-off surprises. For time series data, meaning values recorded over dates, the `/explore-data` skill from the data analyst plugin in Anthropic's knowledge-work-plugins repository directs Claude to look for six temporal patterns:

- **Trend**: sustained upward or downward movement.
- **Seasonality**: patterns that repeat weekly, monthly, quarterly or annually.
- **Day-of-week effects**: differences between weekdays and weekends.
- **Holiday effects**: drops or spikes around known holidays.
- **Change points**: sudden shifts in level or trend.
- **Anomalies**: individual data points that break the pattern.

A busier Saturday would count as a day-of-week effect, while one strange afternoon would be an anomaly. He can upload his sales as a CSV or Excel file and run `/explore-data` on it.